Reaching a newly linked account's page in Anthropic's Verification Portal takes a short sequence at the end of setup. First the portal has to check the link and say that the cloud account is linked. Further prompts may follow, and you complete them before leaving. The control that starts the check is **Verify**, and the one that ends the sequence and takes you to the account's page is **Done**.